**Worked example: tracking progress through "AI Capabilities and Limitations"**

Priya is taking the Claude Academy course "AI Capabilities and Limitations" in order and wants to know how far she has to go at two points.

*After the first section.* She has finished "Getting started", which means she has completed "Intro to AI Capabilities and Limitations", "What We Mean by AI" and "How AI Gets Its Character". Those three lessons are the whole of the opening section. Because the course has 13 lessons in all, 13 minus 3 leaves ten still to take.

*On reaching "Try It Out: Steerability".* The lesson's heading reads "Lesson 11 of 13", so ten lessons are behind her, including the three from "Getting started". The listed time for this lesson is 5 minutes, so she sets that much aside. Its "Previous lesson" link points to "Steerability", and its "Next lesson" link points to "When Properties Collide". Once she completes lesson 11, two lessons remain.

*After lesson 13.* Finishing the lessons does not bring her to the end of the course outline. Two more items are listed after them: the course quiz and then the completion badge.

| Checkpoint | Lessons done | Lessons left |
|---|---|---|
| End of "Getting started" | 3 | 10 |
| End of "Try It Out: Steerability" | 11 | 2 |
| End of the final lesson | 13 | 0, with the quiz and badge to follow |